Lena, a data engineer, often hands Claude Code jobs that take a while, such as updating dozens of pipeline scripts to a new schema. While it works she switches to email or a dashboard, then flips back every few minutes to see whether it is done. Some days she sets a kitchen timer. Other days she forgets, and the finished work sits unnoticed until after lunch.

The Claude Code feature that fits is a Stop hook. Lena configures a Stop hook to send her a desktop notification when a long-running task completes. With it in place, she can turn to other work and come back when the notification appears, with no timer and no repeated checking.

Claude Code is updated frequently, so she looks up the current configuration details for hooks in the official documentation at code.claude.com/docs.